**General HTTP errors from Validate Plugin Marketplace Archive**

Validate Plugin Marketplace Archive, the Claude API endpoint at `POST /v1/organizations/plugin_marketplaces/validate_archive`, can fail in more ways than its two specific codes, `unsupported_charset` (400) and `sandbox_egress_restricted` (403). Like any method, it can also return the API's general HTTP errors. The endpoint checks whether a zipped plugin marketplace would synchronize into claude.ai. It is part of the Plugins API, limited to Claude Enterprise organizations and unavailable to Claude Platform (Claude Console) organizations or organizations with HIPAA readiness enabled.